# Worked Example: Tracing Webhook Events for a Meeting That Was Never Fetched

This trace uses the webhook handler from the Zoom plugin's meeting dashboard example (partner-built/zoom-plugin in anthropics/knowledge-work-plugins). Suppose that nobody has requested the meeting through the REST endpoint, and five correctly signed events arrive at `POST /webhooks/zoom`.

**Event 1, `meeting.started`.** The handler derives the key with `String(payload.object.id)` and finds no record. It creates a minimal one holding the ID, the topic, and empty `participants` and `events` arrays, marked `tracking_status: 'webhook_only'`. It then sets the status to `'in_progress'` and records `payload.object.start_time`.

**Events 2 and 3, `meeting.participant_joined`.** Two different people join. Each event pushes `payload.object.participant` onto the list with the status `'in_meeting'`:

```javascript
meeting.participants.push({
  ...payload.object.participant,
  status: 'in_meeting'
});
```

**Event 4, `meeting.participant_left`.** The first person leaves. The entry is matched by `user_id` and changed in place instead of being removed:

```javascript
const p = meeting.participants.find(
  p => p.user_id === payload.object.participant.user_id
);
if (p) {
  p.status = 'left';
  p.leave_time = payload.object.participant.leave_time;
}
```

Querying `GET /api/meetings/:meetingId/status` at this moment gives `status` `'in_progress'`, `participants_in_meeting` 1, `total_participants` 2, `events_count` 4 and `last_event` `'meeting.participant_left'`.

**Event 5, `meeting.ended`.** The meeting's status changes to `'ended'`, and the handler records `payload.object.end_time` and `payload.object.duration`, which is expressed in minutes. This branch does not alter participants, so the second person keeps the status `'in_meeting'` until a matching `meeting.participant_left` event arrives. The event count is now 5.